**API delete: scoped to the live database**

The API delete for a self-hosted Claude Managed Agents session acts on your database, where it removes the session and its history. Copies held anywhere else are beyond its reach. Examples of such copies are:

- Backups of the database
- Logs and traces that were exported
- Content that the agent wrote to a memory store

Each of these remains as it was after the delete completes.